**Which file answers your question in riv2025-long-horizon-coding-agent-demo?**

Use this guide to navigate anthropics/riv2025-long-horizon-coding-agent-demo, the archived re:Invent 2025 agent that turns GitHub issues into full-stack apps.

**How does a session begin and proceed?** Open `bedrock_entrypoint.py`, the entry point that orchestrates everything. Then read `claude_code.py`, the 2000-line session manager whose agent loop has the Claude SDK talking to Bedrock while code is written to disk.

**What limits the agent's tool calls?** `src/security.py` is the enforcement layer. It contains hooks, which are checks that run before and after tool calls, including `bash_security_hook` and `universal_path_security_hook`. The security allowlists are constants in `src/config.py`, beside the model and port settings.

**Where are spend and heartbeats handled?** See `src/token_tracker.py` for token usage and cost limits, and `src/cloudwatch_metrics.py` for heartbeat metrics.

**What is the agent told?** Look in `prompts/`, which is baked into the Docker image at build time. Its top level holds `system_prompt.txt` for all projects, a general `DEBUGGING_GUIDE.md`, and `FRONTEND_AESTHETICS_GUIDE.md` on UI design anti-patterns. The `canopy/` folder is specific to Canopy, the app the agent builds. It contains `BUILD_PLAN.md` (the full specification, or "brief"), test patterns in `EXAMPLE_TEST.txt`, Canopy debugging tips and system prompt additions.

**What starts, deploys or stops things?** Five workflows in `.github/workflows/` divide this up:

- `issue-poller.yml` is a cron job that finds approved issues every 5 minutes.
- `agent-builder.yml` invokes the AgentCore session, which the Boto3 script `.github/scripts/invoke_agent.py` starts.
- `deploy-preview.yml` builds and deploys to CloudFront on push.
- `deploy-infrastructure.yml` deploys CDK stack changes.
- `stop-agent-on-close.yml` kills the session once the issue is closed.